**`session.thread_created` and its fields**

`session.thread_created` announces a new session thread on the primary stream (`/v1/sessions/{session_id}/events/stream`) of a Claude Managed Agents (beta) session. The event includes `session_thread_id`, which identifies the new thread, and `agent_name`, the agent working in it. When the thread belongs to a workflow run, in which the server runs a program written by the primary thread's agent, the event additionally carries that run's `workflow_run_id`.